Run a follow-up query only if the first one came back empty: decisions like this can be made in code rather than by another model turn. The same goes for repeating a call across a list, chaining calls in sequence, or preparing inputs and cleaning up outputs. The Claude API feature suited to such work is programmatic tool calling, in which Claude writes Python that invokes your tools through the code execution tool, version `code_execution_20260120` or newer.

```python
rows = json.loads(await query_database({"sql": "<sql>"}))
if not rows:
    rows = json.loads(await query_database({"sql": "<sql>"}))
```